**Task tool `mode` parameter has no effect**

*Passing `mode` to the Task tool in Claude Code to set a subagent's permission mode. It's not doing anything. What am I getting wrong?*

Nothing about how you pass it; the parameter itself stopped working. Claude Code 2.1.212, released July 17, 2026, deprecated the Task tool's `mode` parameter, and from that release the parameter was ignored. Subagents inherit the parent session's permission mode by default. In practice, the mode your main session is in is what a spawned subagent gets by default, whatever value `mode` carries. Review any prompts or setups that counted on `mode` to give a subagent different permissions than its parent, since that value has no effect, and drop the parameter from them.